During a design review, an architect tells Yusuf to route the team's Model Context Protocol (MCP) connection through a tunnel. Yusuf searches the client library installed in the repository and finds nothing of the kind. The project pins version 0.110.0 of the Anthropic TypeScript SDK.

The feature is MCP Tunnels, and his pinned version is too old. The TypeScript SDK added support for MCP Tunnels in version 0.112.0, released on 2026-07-16, so he must upgrade to at least that release.

A later version may suit him better. Version 0.130.0, released on 2026-09-30, still described MCP tunnels as a beta, and it made two changes: a read-only `transport` object on the Tunnel, and a one-time relay `token` returned in the create response.